A 400 error from Claude Sonnet 5.5 after setting the thinking type to `"disabled"` means the request used a value this model rejects. Claude Sonnet 5.5 runs with adaptive thinking (the model chooses how much to think) by default. A developer who wants no up-front thinking should keep effort, the control for thinking depth, latency and cost, at `high` or lower and send the lowest thinking setting:

```
thinking: {type: "between_tools"}
```